**Starting a fresh comparison script for Claude on the OpenAI SDK. OpenAI has two ways to generate text. Does it matter which one I write against?**

It matters, because only one of them works. Claude's OpenAI SDK compatibility layer, which accepts OpenAI SDK requests at `https://api.anthropic.com/v1/`, serves Chat Completions (`POST /v1/chat/completions`). The Responses API (`POST /v1/responses`) is not supported.

Write the script against Chat Completions from the start. In the Python OpenAI SDK, given a `client` whose `base_url` is the Claude API endpoint and whose key is a Developer API key from the Claude Console, the call looks like this:

```python
response = client.chat.completions.create(
    model="claude-opus-5-6",
    messages=[{"role": "user", "content": "Summarize TCP in one line."}],
)
```

Any existing code that uses the Responses API has to be converted to Chat Completions before it can run through the layer.